There are two ways for a Claude API call to finish sooner: the model can write at a higher rate, or it can have less to write. A developer willing to give up some capability can take the second route with one setting. The model then spends fewer tokens and each call ends earlier, while the pace of output remains roughly unchanged. That setting is effort, turned down to a lower level. Anyone expecting it to raise the output rate is measuring the wrong quantity; tokens spent and call duration are what move.